Founders losing hours to screening candidates, a growing backlog of support requests, and sales teams tied up qualifying leads instead of reaching real prospects are all cases where one automation could relieve a company's most stretched resource. Startups that win early with agents tend to choose a single high-impact problem of this kind. Anthropic reports this pattern as consistent in "Building AI agents for startups".